How can a C# caller inspect what the Claude API sent in its response headers and still work with a normal `Message`? The request is made so that it returns the HTTP response, the headers are read from it, and `Deserialize()` then produces the message object. In Anthropic's C# SDK the switch is `WithRawResponse`, written right after `client`.

```csharp
AnthropicClient client = new();

using var response = await client.WithRawResponse.Messages.Create(new MessageCreateParams
{
    Model = "claude-opus-5-6",
    MaxTokens = 1024,
    Messages = [new UserMessageParam { Content = "Give me a haiku." }],
});

Console.WriteLine(response.RequestID);
Message message = await response.Deserialize();
Console.WriteLine(message.ID);
```